Fifteen or more tabs is the expected size of the Excel workbook that accompanies an equity research initiation report. The named tabs open with Executive Summary, Assumptions and Historical Financials, continue through Revenue Model, Operating Expenses, Income Statement, Balance Sheet, Cash Flow and Supporting Schedules, and finish with DCF Valuation, Comps Analysis, Precedent Transactions, Scenarios, Sensitivity Analysis and Charts. This list comes from `quality-checklist.md`, the Quality Control Checklist for Initiation Reports in the initiating-coverage skill of the equity-research plugin in Anthropic's anthropics/financial-services repository.